`agents/*.md` files are subagent definitions in Claude Code. Each one describes a specialized subagent with its own prompt and its own tools. A companion directory, `agent-memory/<name>/`, holds persistent memory for subagents. Both exist at two scopes: project scope, under a repository's `.claude/` directory, and global scope, under `~/.claude/`, which applies across all your projects.